**The drive-through kiosk feels slow**

Customers at a coffee chain's ordering kiosk ask a question and then wait awkwardly for the reply. The kiosk sends each question to the Claude API, and the developer needs to work out where the time goes.

The quantity to measure is latency: the delay between submitting a prompt and receiving the generated output. Lower latency means faster responses, which is crucial for real-time applications, chatbots, and interactive experiences like this one.

Several factors can affect it: model size, hardware capabilities, network conditions, and the complexity of both the prompt and the generated response. That list gives the developer an order of investigation. She can test the store's network connection, review how elaborate the prompt has grown, look at how complex the replies are, and consider the size of the model in use.